# Decision guide: what to do after `File is not valid UTF-8` in Claude Code

Claude Code puts `File is not valid UTF-8` in the tool result when Claude tries Edit, Write or NotebookEdit on a file that fails to decode as UTF-8. The change is refused and the file keeps its previous contents. These three tools write UTF-8, or UTF-16LE behind its byte-order mark, and they never convert an encoding on their own, so the next move depends on what you want the file to be.

**Is the file text in a legacy encoding that should stay that way?** For a file in Windows-1252, Shift-JIS or GBK, let Claude make the change with a shell command that reads and writes that encoding and leaves the other bytes intact. The message names `iconv` and PowerShell `Get-Content`/`Set-Content -Encoding`.

**Do you want to go on using the Edit tool?** Convert the file to UTF-8, then ask Claude to make the edit again.

**Was the file supposed to be UTF-8 already?** The check looks at all of the file's bytes, so a single invalid byte sequence is enough to trigger the refusal. You have two routes. Repair the invalid bytes and have Claude retry the edit, or let Claude change the file with a command that works on bytes, such as `LC_ALL=C sed`.

**Should the whole file be replaced with new UTF-8 text?** Write won't overwrite it in place. The file has to be deleted first, and then Claude can create it with Write.

**Could the file be binary?** Binary content produces the same message. The shell-command route in the message is offered only for files that are text.